**Must I parse the raw HTTP response to reach a field the types omit?**

*I was planning to bypass the parsed `message` object, since I assume the Anthropic TypeScript SDK keeps only the properties it has definitions for.*

Skip the manual parsing. The SDK doesn't validate the Claude API's response or strip extra properties from it, so an undocumented property is still on the object you get back. Only the compiler objects, and there are two ways around that: a `// @ts-expect-error` comment, or a cast to the required type. With a placeholder property named `baz`:

```typescript
// @ts-expect-error baz is undocumented
console.log(message.baz);

const extended = message as Anthropic.Message & { baz?: string };
console.log(extended.baz);
```

Since nothing is validated, your cast isn't checked against the data that arrived.